While building a scorecard for her nonprofit's Claude organization, data analyst Mei finds rows that are neither good nor bad. Her percentage of passing checks drops whenever she counts them, and she wants to know what they are.

The rows come from the Compliance API call `GET /v1/compliance/organizations/{organization_id}/security_posture`, where each security control's `status` explains its result. Two values cover her case. `descriptive` means that the control is reported for information only. `not_applicable` means that the control does not apply to the organization.

Mei can show these in their own group and leave them out of the percentage. The `rating` field also has a value named `descriptive`, meaning not rated, and it is broader: it includes controls that do not apply or could not be read. She needs `status` to tell those cases apart. While the status is `descriptive` or `not_applicable`, the control's `attestation` field is null.